`read:org_audit`, the read-only audit scope for Enterprise Admin API keys, extends to member content as well as administrative data. Where the Compliance API is enabled, a key with this scope reads members' chats, files, projects, artifacts, and session transcripts. The scope includes every read endpoint of the Compliance API, and the access to this content depends on that API being enabled.